**Q: If I close the matter I'm currently working in with claude-for-legal's regulatory-legal plugin, I end up with no active matter. Correct?**

Correct. The command is:

```
/regulatory-legal:matter-workspace close <slug>
```

The matter-workspace skill directs Claude to confirm that the folder `matters/<slug>/` exists, append a "Closed" entry with today's date to the matter's event log, `history.md`, and move `matters/<slug>/` to `matters/_archived/<slug>/`. If the matter you closed was the active one, the `Active matter:` line in the practice-level CLAUDE.md is reset to `none — practice-level context only`. That reset applies only when the closed matter was the active one. The files are moved into the archive folder and are not deleted.